Python code that needs to receive work items without running the tools in the same process uses a mid-level poller rather than the full worker loop. This is the usual basis for launching one container per session on a self-hosted Claude Managed Agents environment. The caller supplies the environment's ID and key, plus options for draining, blocking, reclaiming and stopping, and gets back a sequence of `work` items. In the Python SDK's beta namespace the call has this signature:

```python
client.beta.environments.work.poller(
    environment_id=, environment_key=, drain=,
    block_ms=, reclaim_older_than_ms=, auto_stop=
)
```